**As I remember it, Claude Code's Read tool just errors out when a file is too large. What's this "PARTIAL view" notice I'm seeing?**

The hard error you remember was the older behavior. Claude Code 2.1.145 (May 19, 2026) improved the Read tool for the case where a whole-file read exceeds the token limit. Instead of failing, the tool returned a truncated first page of the file together with a "PARTIAL view" notice.

The notice means the read succeeded only in part: the result holds the opening portion of the file and not its full contents. It applies to whole-file reads that go over the token limit.